**Stopping malicious code from silently adding Claude Code hooks**

A hook can run any shell command with the same permissions as the person using Claude Code, so one slipped into a configuration by malicious code would be dangerous. Hooks that the user has knowingly set up and approved carry those same permissions too. Against unnoticed additions, Claude Code holds back any direct edit to a hook configuration file until it has been reviewed, and that review happens in the `/hooks` menu.